**Will a partial update wipe my header setting?**

*I have a Claude Managed Agents environment-variable credential with header and body injection both on. Since omitted fields default to false on create, I expect that updating with only `body` will disable `header` too. Also, do I need to restart my session?*

Updates behave differently from creates. `injection_location` sets which request parts receive the vaulted secret, and on an update its fields merge individually. The following value disables body substitution and leaves `header` unchanged:

```json
"injection_location": { "body": false }
```

Your `environment_variable` credential ends up header-only, because `header` was already on. No restart is needed either: for a session that is running, the update takes effect on the session's next operation.